To protect a Claude Enterprise organization with an AWS KMS key, an Owner or Primary Owner works in claude.ai and fills in one dialog. It asks for a **Display name**, the choice of **AWS KMS**, and a checkbox stating that the documentation on customer-managed encryption keys (CMEK) has been read. After **Continue**, the ARN is pasted into **KMS key ARN** and submitted with **Add**. The dialog opens from **Add key**, in **Encryption keys** on the Data and privacy page under **Organization settings**.